**Do the Zoom Probe SDK's JavaScript and WASM files really have to come from the same release?**

Yes, according to the Probe SDK upgrade checklist in the partner-built Zoom plugin for Claude, which lives in Anthropic's knowledge-work-plugins repository. The step reads: "Pin JS/WASM assets to the same Probe SDK release and prevent mixed-version loading." That is two jobs. You fix both the JavaScript (JS) and the WebAssembly (WASM) assets to one release, and you make sure a page can't load JS from one version alongside WASM from another. The same reference lists runtime JS/WASM URL override mismatches as a compatibility risk, so check any overridden URLs as well.